**Telling Claude why an output is ideal**

A sample output shows Claude what to produce but leaves the reasons for its quality unstated. In a prompt for athlete meal plans, one added sentence supplies those reasons:

```
</ideal_output>

This example meal plan is well-structured, provides detailed information on food choices and quantities, and aligns with the athlete's goals and restrictions.
```

The sentence follows the XML tag that closes the sample output. Appending a brief explanation like this is known as adding context to examples, and it increases their effectiveness.